**A teammate says Claude API prompt caching takes 90% off every request. True?**

No, that overstates it in three ways. Prompt caching, which you can enable in the TypeScript SDK with a top-level `cache_control: { type: "ephemeral" }` on `client.messages.create`, makes repeated context cheaper, with these limits.

The first request is billed at full cost, so the discount starts only with subsequent requests. The discount also covers just the cached portion, and anything outside that portion doesn't receive it. Finally, 90% is an approximate magnitude. The price of a cache read, meaning reuse of cached content, differs by model, so no single percentage holds for every model. For a real calculation, use the cache read price of the specific model you call.